**Pre-launch checklist for a Claude Managed Agents integration**

Work through these items before sending production traffic to Claude Managed Agents (beta).

- [ ] **Environment calls are funneled through a narrow queue.** Keep them at 5 concurrent or fewer and under 60 requests per minute (RPM) for the whole organization. Environments are the only endpoint group that lists a concurrency cap, and their RPM is the smallest.
- [ ] **Capacity estimates have a request column and a token column.** Endpoint calls spend per-organization RPM, which is tracked apart from Messages API token limits. Inference inside sessions spends the organization's standard input and output tokens per minute (ITPM/OTPM).
- [ ] **Files and Skills traffic is estimated on its own.** Those endpoints are under the standard tier-based rate limits, not the RPM figures for Agents, Sessions, Vaults and Environments.
- [ ] **Python and TypeScript list loops are not wrapped in extra paging code.** Iterating the result already moves forward through all pages by following `next_page`:

  ```python
  for environment in client.beta.environments.list():
      print(environment)
  ```

  Listing is an Environment operation, so the requests behind this loop fall under the 60 RPM limit.
- [ ] **Hand-written pagers know which cursor scheme they speak.** Most Managed Agents lists accept `page` and return `next_page`. Message Batches, Models and several Admin API endpoints accept `after_id`/`before_id` and return `has_more`, `first_id` and `last_id`. Code that lists both sessions and models needs both schemes.